**Kotlin MCP client: how to turn a `JsonObject` into Anthropic's `JsonValue`?**

Go through Jackson. An MCP tool's schema properties arrive as a kotlinx.serialization `JsonObject`, while the Anthropic SDK (`com.anthropic:anthropic-java`) builders take its own `JsonValue` type. The Kotlin MCP client tutorial, written for MCP protocol version 2025-11-25, bridges the two with a small extension function:

```kotlin
private fun JsonObject.toJsonValue(): JsonValue {
    val mapper = ObjectMapper()
    val node = mapper.readTree(this.toString())
    return JsonValue.fromJsonNode(node)
}
```

The function writes the object out as a string, parses that string into a Jackson tree with `ObjectMapper.readTree`, and wraps the resulting node using `JsonValue.fromJsonNode`. The tutorial calls it on `tool.inputSchema.properties` when building the tool definitions it sends to Claude.